**Tracing labeled content that Claude was able to read**

Diagnosis takes two logs in Claude Desktop's logs directory when the local Microsoft 365 connector lets through an item with a blocked Microsoft Purview label. An administrator starts in `main.log`, searching for a line that names the label list's field with the spelling used in the configuration. Next comes the connector's log, `mcp-server-office365-builtin.log`, where the `observedLabelIds` value is compared with the configured labels. For a file, that value is on the `read_sensitivity_labels_observed` line. For an email, it is on the `mail_sensitivity_label_checked` line.